An MCP Working Group that wants to take on more territory cannot settle the matter internally under the sample authority table, since Core Maintainers must approve it. Admitting someone as a WG Member follows a different route and rests with WG Member sponsors. The Model Context Protocol's SEP-2149 (MCP Group Governance and Charter Template, created 2025-01-15, Final) lists these two cases in its example table under the decision types "Scope expansion" and "WG Member approval".